**Does making a tag mandatory force incognito chats into a tag value?**

It doesn't. The Usage and Cost Analytics API, in beta under the header `analytics-usage-cost-2026-08-24`, treats every incognito chat as a chat with no value for the tag. When you group by a chat and session tag with `tags.claude_apps[<key>]`, the usage and cost of incognito chats appear in the rows where the `tags.claude_apps` value is `null`, alongside other chats and sessions that had no value. A required tag doesn't remove these rows, so an organization whose members use incognito chats should expect that usage to be counted there.